**Giving Claude Code instructions that carry across sessions**

*I'm new to Claude Code, and I find myself retyping the same background about my project each time I begin a session. Can I write it down once and have Claude pick it up?*

You can, and CLAUDE.md is the feature for it. CLAUDE.md gives Claude persistent instructions and context, and it loads at the start of every Claude Code session. Put the standing material there, such as the project background and instructions you currently repeat, and Claude has it from the beginning of each session. Your prompt can then focus on the task at hand.